**What are my options for pre-approving the tools a skill needs in a Claude Agent SDK session? Are there cases where it won't take effect?**

For a project skill (in `.claude/skills/`) or a personal skill (in `~/.claude/skills/`), you have two places to do it. One is the `allowed-tools` field in the frontmatter of the skill's `SKILL.md`. The other is your query configuration, through the `allowedTools` option in TypeScript or `allowed_tools` in Python.

Two exceptions apply. If your organization sets `allowManagedPermissionRulesOnly` in managed settings, Claude Code ignores both the frontmatter field and the query option. Skills synced from claude.ai are also a separate case, since they follow their own frontmatter rules.